**Showing the user a warning from a Claude Code hook**

To put a warning in front of the user, a Claude Code hook exits 0 and prints a JSON object containing the warning text. Programs that consume Agent SDK output, or that run Claude Code with `--output-format stream-json`, can receive this warning as an `SDKInformationalMessage`. Certain events, including `Notification` and `StopFailure`, drop it. The JSON field that carries the warning is `systemMessage`.